While wiring up a dispatch assistant for a locksmith network, a developer types the environment's friendly label, "my-dev-env", into the session call and then hesitates over whether that is the value wanted.

Claude Managed Agents links a session to its environment by ID. In the TypeScript SDK, `client.beta.environments.create` returns an object whose `id` looks like `env_...`, and that value goes into the `environment_id` field of `client.beta.sessions.create`:

```typescript
const environment = await client.beta.environments.create({
  name: "my-dev-env",
  config: {
    type: "cloud",
    networking: { type: "limited", allow_package_managers: true, allow_mcp_servers: true },
  },
});
console.log(environment.id); // env_...

const session = await client.beta.sessions.create({
  agent: agent.id,
  environment_id: environment.id,
  async_tools: { type: "enabled" },
});
```

The `env_` prefix lets the developer recognise the right value at a glance. The `agent` variable is the result of an earlier `client.beta.agents.create` call, since a session needs an agent that already exists.